A connection to api.usebondery.com, together with six skills named catch-up, get-to-know, onboarding, reach-out, remember and share-person, is what a user gets from one plugin in the Claude marketplace. Those skills cover briefings, research on a person, an introduction, weekly outreach, saving records and emailing contact cards. The plugin that bundles them is Bondery, a personal relationship manager (PRM).